For call prep, account research, competitive battle cards or pipeline reviews in Claude Cowork, the matching bundle of skills and connectors is Anthropic's Sales plugin, which works with HubSpot, Close, Clay, ZoomInfo, Fireflies and Slack. For PRD writing, feedback clustering, competitive teardowns or sprint updates, the fit is Anthropic's Product plugin, whose connectors are Linear, Notion, Slack and Atlassian, covering Jira and Confluence. Both are ready-made plugins published by Anthropic.